While testing a recipe-recommendation app on k3s, a developer points the Claude client at the token that Kubernetes gives every pod by default, forgetting the special one he meant to mount. To his surprise, authentication succeeds.

The app uses Workload Identity Federation (WIF), in which a federation rule lists the claims that a pod's token must carry to be exchanged for an Anthropic access token. His rule's `match` block checks only `subject_prefix`. Without an `audience` matcher, a Kubernetes federation rule also matches the cluster's default-audience tokens, and every pod already has one of those projected. A pod whose service account fits the subject therefore needs no token minted specifically for Anthropic.

To make Anthropic reject default-audience tokens, he adds `"audience": "https://api.anthropic.com"` to the rule's `match` block and sets `audience: https://api.anthropic.com` on the pod's `serviceAccountToken` projection, so that both sides carry the same value.